`--max-hold-min <n>` works with `--hold-idle-file`, the file a host keeps changing to hold an idle session on a Claude Code self-hosted runner. It releases a held session anyway N minutes after the session went idle. The default is `1440` minutes, and `0` turns the hold off. A value at or below `--release-idle-session-min` holds nothing. The variable `SELF_HOSTED_RUNNER_MAX_HOLD_MS` takes milliseconds. It requires Claude Code v2.1.311 or later, in self-hosted environments (public beta on Team and Enterprise plans).

```bash
claude self-hosted-runner --environment-secret-file /etc/runner/secret \
  --release-idle-session-min 30 \
  --hold-idle-file /var/run/runner/hold --max-hold-min 240
```